The request "as a plugin folder I can push to GitHub for the directory" is the wording to use when exporting a plugin made with Create with Claude in claude.ai or the Claude desktop app. Send it in the conversation where Claude made the plugin, asking for the plugin in that form. Claude responds by producing a zip, which you download. The zip holds the plugin folder you'll check and later push to GitHub for submission to Anthropic's directory.